**Q: What permissions does it take to switch on the Compliance API for Claude Platform on AWS? Is being an admin enough?**

The Admin role is only half of it. You also need the `UpdateComplianceSettings` IAM action, and with both in place you turn the Compliance API on in the Claude Console. After it is enabled, AWS credentials let you do two things on Claude Platform on AWS: read the Compliance API's Activity Feed and use the Safety Cases API. Keep in mind that the Safety Cases API is in beta. The order matters, so enable the Compliance API in the Console first and then make those calls with your AWS credentials.